**Surely my Python code has to open the spiffe-helper token file and hand it to the Anthropic client? We use Idira SWA.**

It doesn't. In the file-based Workload Identity Federation setup for Idira Secure Workload Access (SWA), you construct the Anthropic Python client with no credential arguments. The SDK reads the JWT-SVID (the short-lived token carrying your SPIFFE ID) from the path in `ANTHROPIC_IDENTITY_TOKEN_FILE`. It also reads `ANTHROPIC_FEDERATION_RULE_ID`, `ANTHROPIC_ORGANIZATION_ID`, `ANTHROPIC_SERVICE_ACCOUNT_ID`, and `ANTHROPIC_WORKSPACE_ID`. With those five variables set, run this where the workload runs:

```python
import anthropic

client = anthropic.Anthropic()

message = client.messages.create(
    model="claude-opus-5-6",
    max_tokens=1024,
    messages=[{"role": "user", "content": "Hello, Claude"}],
)
print(next(block.text for block in message.content if block.type == "text"))
```